**Decision guide: acting on a Claude effort curve**

An effort curve plots pass rate and cost per task for one workload at several values of `output_config.effort`, on a Claude model that exposes the effort parameter. Before acting on it, check that the sample contained a known hard case. Easy tasks produce the flattest curves, and the benefit of higher effort shows up in the hard tail, so a sample without one can hide a real difference.

Next, check the size of the gaps. On single runs, a difference of a task or two in pass rate, or of cents in mean cost, is within noise. When two settings are that close, offer repeat trials at just those settings, along with what the trials would cost.

Then match the shape to a decision:

| Shape | What it means | What to do |
|---|---|---|
| Flat | The lower setting does this workload's work | Use the lower setting |
| Steep | The higher setting is earning its cost | Keep it, with the measurement as support |
| Mixed | Some tasks flip between settings | Name the tasks that flipped |

The flipped tasks in a mixed curve are candidates for two further levers. One is re-running failures: when tests, a checker or a validator give a usable failure signal, run everything at a low setting and repeat only the failures at a higher one. The other is varying effort per user turn, with routine turns at the lower setting and harder turns raised. Both trade capability for cost, so validate each on the eval as a separate change.